**Automating a prompt revision while keeping control**

Editing prompts by hand isn't the only way to prepare a Claude API application for Claude Opus 5.6. The work can be delegated, with a condition that only problems the developer confirms get fixed. Claude Code accepts such a request through its `/claude-api` command, followed by a plain-language instruction that points to the Opus 5.6 prompting guide:

```text
/claude-api update my prompts for claude-opus-5-6 using https://platform.claude.com/docs/en/build-with-claude/prompt-engineering/prompting-claude-opus-5-6. Only fix behavior that I confirm.
```